Aiko, a product manager, keeps pasting chat messages and chunks of a requirements draft into Claude so that it can write a design spec, then pastes the result back into her team's project page. She would like Claude to work with those tools directly.

In Claude Cowork she adds a connector for each tool she wants Claude to use. The Slack connector lets Claude read the project channel and the DM threads where the real decisions were made. The Notion connector lets it pull the meeting notes and the PRD draft, and write the finished spec back to the project page. A Figma connector is optional; with it, Claude references the exploration frames and pulls screenshot annotations into the spec. Aiko controls the permissions and access.